A tutoring app's lead developer wants Anthropic's staff taken out of reviewing flagged activity in one workspace, and can't work out which Claude Console option does that. The workspace runs on Claude Platform, meaning the Claude API set up in the Claude Console, and uses Anthropic-managed storage, which is storage that Anthropic runs.

The setting is Anthropic Human Review, which lets a small, specialized team at Anthropic review what automated safety monitoring finds. If the Claude Console shows the question **Who reviews flagged cases?**, the answer controls it. Choosing **Anthropic** turns Anthropic Human Review on. Choosing **My organization** turns it off, which is the choice this developer needs.

The switch is not instant. A change to Anthropic Human Review takes up to 2 hours to apply, so the developer should plan any checks for after that window has passed.